**On Agent SDK 0.2.x in TypeScript, is there a shortcut for one question and one answer without opening a V2 session?**

Yes, `unstable_v2_prompt()` was made for simple single-turn queries where no session has to be maintained. You await it with the prompt and an options object, check that the result's `subtype` is `"success"`, and read the answer from `result.result`:

```typescript
import { unstable_v2_prompt } from "@anthropic-ai/claude-agent-sdk";

const result = await unstable_v2_prompt("What is 2 + 2?", {
  model: "claude-opus-4-7"
});
if (result.subtype === "success") {
  console.log(result.result);
}
```

This works only on TypeScript Agent SDK 0.2.x or earlier. Version 0.3.142 removed the function with the rest of the V2 API, which is no longer supported. After upgrading, use `query()` for the same job.